Consider a research assistant built on Claude Opus 4.8 that answers without running the web search tools it was given. A clear explanation in the prompt of why and how to use those tools addresses this. The developer can also turn up the effort parameter (intelligence versus token spend), since higher effort increases tool usage, particularly in knowledge work. For agentic search and for coding, the levels that show substantially more tool usage are `high` and `xhigh`.